**The `--eval` loop in Agent Battle**

`--eval` is the fast decision-probe loop in "Agent Battle", a Code with Claude workshop in Anthropic's `anthropics/cwc-workshops` repository where participants configure a Claude Managed Agent that drives a local game bot. The loop tests a configuration change in about 30 seconds. Participants can use it before committing to a run, which lasts 5 minutes.